Some instructions are known before a Claude Managed Agents session starts, and others only turn up later. The early ones form the top-level system prompt, which is set by the agent definition's `system` field and cannot change while the session lasts. The later ones get added as a `role: "system"` turn, leaving the original prompt in place and unreplaced. On models that support it, the event that performs this mid-session addition is `system.message`.